# Four ways @Claude settings combine: a comparison

@Claude's configuration is resolved along a chain of three levels: a channel agent scope (an overlay for one Slack channel), a workspace agent scope (an overlay for all channels in one Slack workspace), and the org-level agent. According to the `config-guide` skill in Anthropic's claude-tag-troubleshoot plugin, inheritance along this chain is per-field, not all-or-nothing. One field may pile up across the levels while another is taken from a single level.

| Rule | Example fields | What a narrower scope can do |
|---|---|---|
| Concatenation | Custom instructions | Append its text after its parents' text |
| Union | Skills, plugins | Add items, but not remove a parent's |
| First-non-empty | Default environment, default model | Supply the value by setting it, or inherit by leaving it unset |
| No inheritance | Memory | Use only its own isolated store |

Concatenation and union both accumulate. Custom instructions are joined in the order org, workspace, channel, which puts a channel's instructions last, and they never replace what came before them. Skills and plugins are merged as sets, so a parent's skill or plugin remains present in every scope beneath it.

First-non-empty selects one value. For the default environment and the default model, resolution starts at the channel agent scope, moves to the workspace agent scope and ends at the org-level agent, and the first level with a value provides it.

Memory stands apart from all three patterns. It belongs to each agent scope and is never inherited, so a channel agent scope receives nothing from the memory store of its workspace agent scope.